A freelance web developer scanned a client's online shop, fixed what turned up, and shipped. Weeks later a colleague finds a bug the scan never mentioned. She asks whether the miss is itself a security flaw to report against the scanner.

Under the security policy of the Claude Security plugin for Claude Code, it is not. Findings that a scan produces about the user's own code are out of scope for security reports. The policy explains that the scan is "best-effort by design, so a missed vulnerability there is a quality issue, not a plugin vulnerability." What the policy treats as in scope is a vulnerability in the plugin's own code: its scripts, workflow, skills, agent definitions, and hooks. The shop's bug lives in her client's code, so it falls outside that list.